**Last stretch of the 100-day plan in value-creation-plan: what's in it?**

Days 61-100 after closing are labeled "Execute & Measure" in the `value-creation-plan` skill, part of the private-equity plugin in Anthropic's anthropics/financial-services repository. Four items fall in this final phase. The first results from quick-win initiatives come in, and the first board meeting with operating metrics is held. A progress report is produced on each value creation lever, meaning each revenue, margin or strategic action in the plan. The plan is then adjusted based on early learnings. The two earlier phases are "Stabilize & Assess" (Days 1-30) and "Plan & Initiate" (Days 31-60).